Marcus, a backend engineer, wants shorter tool text in his Claude Code sessions. On v2.1.280 or later he sets `CLAUDE_CODE_MAX_MCP_DESCRIPTION_LENGTH`, the environment variable that sets how many characters of an MCP (Model Context Protocol) server's instructions and tool descriptions Claude sees. He picks a small number, yet one connected server still seems to deliver all of its text.

This is expected if the server is one that Anthropic hosts. Descriptions and instructions from some of the MCP servers Anthropic hosts at `api.anthropic.com` reach Claude in full, and the variable doesn't cut them. The exemption covers some of those hosted servers, not necessarily all of them. For other servers, his number replaces both default limits: 4,096 characters for server instructions and upfront-loaded tool descriptions, and 16,384 for descriptions loaded through tool search, Claude Code's on-demand tool loading.